**Do I need two separate sets of history rules, one for prompt caching and one for keeping thinking valid on Claude Fable 5.2?**

One set covers very nearly all of it. Preserved thinking on Claude Fable 5.2 requires that the `system` prompt, the set of `tools` and the earlier messages match what each `thinking` block's `signature` recorded. Most edits that invalidate thinking also restart the prompt cache, so both reward the same habit: append new content and leave what was already sent alone.

A harness that is already append-only for caching pays nothing extra for preserved thinking. Keep in mind that the overlap is "most edits", so the two disciplines are very close without being identical.